# Troubleshooting: routing got worse with no deployment (Claude Managed Agents)

**Symptom.** A ticket-triage agent on Claude Managed Agents begins sending tickets to the wrong team, and the deployment history shows no release.

**Likely cause.** Someone published a new prompt version with a Python SDK call like this one, which supplies the current version and the new system prompt and returns the agent at its next version number (v1 becomes v2):

```python
agent = client.beta.agents.update(AGENT_ID, version=agent.version, system=V2_SYSTEM)
```

Every API key in the workspace is able to call `agents.update`, and no approval step is built into it. Callers that create sessions with the bare agent ID move to the new prompt on their next session.

**Confirm it.** Compare the two versions on labelled data. The Claude Cookbook tutorial on prompt versioning and rollback (April 7, 2026) ran 20 labelled support tickets across 4 teams, each in its own session pinned to the version under test, and scored accuracy per team. In its published run, with `claude-sonnet-5-5` as the default model, v2 added a broad rule sending any mention of API usage, rate limits, quotas or request volume to `api-platform`. Billing accuracy fell from 4/5 on v1 to 2/5 on v2, while the other three teams stayed at 5/5.

**Fix.** Versions are immutable, so the earlier prompt is still on the server under the same agent ID. Point callers back at it:

```python
session = client.beta.sessions.create(
    agent={"type": "agent", "id": AGENT_ID, "version": 1},
    environment_id=ENV_ID,
)
```

This rollback needs no deploy. In the tutorial, rerunning the billing tickets through version 1 scored 4/5 again.

**Prevention.** Have production callers pass an explicit version, so that a later update carries no traffic until someone promotes it.